# Decision guide: reporting a root cause when the evidence is incomplete

The root-cause-capa skill in Anthropic's Claude for Manufacturing plugin gives Claude one constant rule: causes are reported as ranked candidates, each with supporting and contradicting evidence, and never as a lone unqualified answer. The cases below show how the skill applies that rule. D4 and D7 refer to the Root cause and Prevent recurrence disciplines of the 8D, an eight-part problem-solving report.

**Is the candidate still a symptom?**
If a system-level change could not prevent it, keep pushing. A symptom shows who should be spoken to, but D7 needs the root cause, which shows what must change so the problem cannot happen again.

**Are there several candidates?**
Order them by evidential strength, and attach to each one the test that would confirm it and the test that would kill it. With those tests the list works as a plan.

**Which test runs first?**
The quality engineer chooses the cheapest test that discriminates between candidates. Working through the list from first to last is not the intended method.

**Do two candidates have equal support?**
Show both. Breaking the tie to make the answer look cleaner is not allowed. The stated tie is itself a finding, since it records that the evidence on hand cannot separate the pair and identifies the test that can.

**What goes into D4?**
Write the leading candidate and keep its ranking and contradicting evidence intact, without collapsing the list into one confident statement.

**What if the leader is not clearly ahead?**
D4 says so and names the deciding test. A customer who sees a stated confidence alongside a verification plan is told truthfully where the investigation stands.